`tres-report-analyzer` is the skill in the TRES Finance plugin for Claude Code that examines uploaded TRES Finance report exports in XLSX format. It first identifies which type of report it has been given by looking at the sheet structure. It then runs targeted checks through the script `scripts/analyze_report.py` and finishes with a summary of anomalies and action items.